At a diagnostics lab, an IT manager named Henrik freezes software versions for long stretches to avoid surprises. He plans to do the same with Claude Code and Claude Desktop once the lab has the HIPAA configuration, the Claude Enterprise setting for organizations that handle protected health information and have a Business Associate Agreement with Anthropic.

A long freeze can leave developers locked out. For organizations with the HIPAA configuration, Anthropic's servers reject requests from versions older than the minimum version. The requirement is Claude Code v2.1.285 or later and Claude Desktop v2.19675.0 or later, and Anthropic raises the minimum over time.

Henrik should keep both apps updated as an ongoing task. If a computer falls behind, Claude Code requests fail with an `API Error`, and Claude Desktop shows an **Update required** dialog.